**Q: Reviewers approved version X of a plugin last month. Could its code have been edited since? And where do they get files for the next review?**

A version's files never change in the Claude Enterprise Plugins API, so what they reviewed is still what version X contains. Skip an already reviewed version unless its `content_scan` has changed since the review.

For each plugin your inventory flags, download the archive of the served version, the one members receive:

```
GET /v1/organizations/plugins/{plugin_id}/versions/{served_version_id}/content
```

Also fetch any unserved version that meets one of your flagging tests by putting that version's ID in place of `{served_version_id}`. `GET` endpoints accept the `read:plugins` scope on an Enterprise Admin API key.